Claude's prompt cache, which stores the processed state of a prompt prefix for reuse, has three practical constraints according to Anthropic. It is pinned to a specific model. Its reads must be byte-exact across the full span of the prompt. It also has a limited time-to-live (TTL). These limits matter when a conversation is forked: subagents and branches share the parent's cache only when the fork's prefix is byte-identical, the fork runs on the same model, and it uses the same effort.